Marcus runs a small design studio and pays for his own Claude Max subscription. He heard that colleagues at another company ask Claude for help right in their Slack channels, and he can't find how to switch that on for his studio.

The product he heard about is Claude Tag, and his plan is the obstacle. Claude Tag is offered on Team and Enterprise plans, on Anthropic's first-party service. None of the individual plans include it: not Free, Pro, Max, or Ultra. It's also unavailable for third-party deployments, so a company that uses Claude through one can't get it that way. To use it, the studio needs a Team or Enterprise plan directly with Anthropic, and it then pairs its Slack workspace with its Claude organization.